**I thought the typing effect in chat UIs was an animation played over a finished answer. Is that how to do it with Claude?**

For a streamed Claude support chatbot, the effect comes from the response itself arriving in pieces. Use the Anthropic Streaming API to get streaming responses, set up your front end to handle the incoming chunks of text, and display each chunk as soon as it arrives. Showing chunks on arrival is what simulates real-time typing.

The customer therefore receives the answer progressively, without waiting for the entire response to be generated. A further implementation step is a mechanism that saves the full response for users who navigate away and return.